**The `models` field of a rate-limit entry**

`models` lists the model names, aliases included, that an entry's limits apply to in the response of the Claude API's `GET /v1/organizations/rate_limits`. It is `null` whenever `group.type` is something other than `model_group`. The list covers the models your organization has access to, which means two organizations can see different contents.